The `start` skill in Anthropic's productivity plugin has Claude turn the results of its optional comprehensive scan of chat, email, documents and calendar into a braindump of people, projects and terms. Claude presents these findings in three groups by confidence. "Ready to add" holds high-confidence items that Claude offers to add directly. "Needs clarification" holds items to ask the user about. "Low frequency / unclear" holds items noted for later.